A company that manufactures trucks already knows that its images contain trucks; what it wants recorded are details such as models, colors and positioning. That is how Olivier Grenet, a CTO and co-founder, summarized feedback from truck-making customers in an Anthropic case study. The study says Claude supplied this domain-specific detail for automotive clients, naming the model, color, features and positioning of a vehicle. Grenet's company is Wedia, which integrated Claude into its digital asset management platform.